Mention-only replies can be turned on for Claude Tag across a whole Slack group DM. At the top level of the conversation, send:

```text
@Claude only reply here when someone mentions you.
```

Claude posts a card with **Confirm** and **Cancel** buttons in the thread under the message. Someone must select **Confirm** within 30 minutes. That person needs a connected Claude account in the organization and can't be a Slack guest. The setting then applies to everyone in the group DM.